**`external_key.failed` and its recovery counterpart**

`external_key.failed` is an organization webhook event that Anthropic added to Claude Platform on November 16, 2026. Anthropic sends it when an organization's key management service keeps refusing a customer-managed encryption key. A second event type, `external_key.recovered`, was added the same day and is sent when the key works again. Organization webhooks were in beta when both were introduced.